To look over a Claude Code plugin and decide its scope before anything is installed, leave the `@marketplace` part off the install command in your terminal session and avoid selecting a suggestion. Typing something like `/plugin install commit-commands` brings up the plugin's details pane. A plugin name can appear in several marketplaces, so in that case confirm the origin by checking the pane's **Marketplace** row.